**`/buddy` in Claude Code (removed)**

`/buddy` is a removed Claude Code command. Through January 3, 2027 UTC, running it hatched a virtual pet, and the pet sat beside the message box. The command is no longer part of Claude Code, so it should not be recommended as something a person can run in a session today.